Yuki asked Claude Code in the Claude desktop app to tidy up a script, and the file changed without any request for her approval. A small `+12 -1` label appeared, and she doesn't know what it means.

The explanation is the permission mode, the setting that determines whether Claude waits for approval. It is shown in the row under the prompt box of the **Code** tab. In **Auto** or **Accept edits** mode, Claude applies its file changes itself and displays an indicator such as `+12 -1`. Clicking the indicator opens the diff view, where Yuki can review what was modified. To be asked before each change, she would use **Manual** mode. The Code tab requires a Pro, Max, Ultra, Team, or Enterprise subscription.